**Finance wants Claude spend per model, but AWS Cost Explorer gives us one lump line. Where's the detail for Claude Platform on AWS?**

It's in the Claude Console. AWS Cost Explorer displays the aggregated Claude Consumption Unit (CCU) line item, which is the lump you're seeing. The **Cost** page in the Claude Console splits cost by model and by workspace, so that is the page for your finance team's question.

For token counts, open the **Usage** page, which reports token usage by model, workspace, and dimension. Allow a few minutes after a request for its data to appear there. Invoices are a separate matter: on Claude Platform on AWS, invoicing is managed by AWS Marketplace.